A customer saved a $200 monthly spend cap for a live app, later went through Linked billing approval again, and chose not to enter an amount. The $200 cap still holds. Had no cap been saved before, the customer's default cap would apply instead. This follows from how **Continue without a limit** works on the approval page: it stores nothing new. Until an app is live, other cap rules for testing apply. Linked billing is in beta on the Claude API.